**Prompt engineering compared with fine-tuning**

Prompt engineering had two advantages over fine-tuning in the Claude Cookbook guide "Retrieval augmented generation", published July 2, 2024. First, it was more effective at helping a model understand and use external content, such as retrieved documents. Second, it preserved the model's general knowledge and capabilities, while fine-tuning carried a risk of catastrophic forgetting, in which that general knowledge is lost.